Being told that a plugin's name is already in use does not prove that somebody else took it. A previous upload attempt from your own code may have made the plugin, so that possibility is the first thing to check in the Claude Plugins API. The error is `plugin_name_taken`, sent with `409`. Other upload failures with that status are handled through the failure tables for Create a plugin and Create a version, and such a request is almost never stored.